Worked example: which part of the Quinbook plugin answers which request

Quinbook, a plugin in the Claude marketplace, lets a user talk to their quinbook ticketing system in plain language. It offers bookings, slots, the calendar, contacts, coupons and cart/order operations as tools, meaning operations Claude can call on the user's behalf. Consider an illustrative user who works with two companies in quinbook and sends several requests in one sitting.

Access comes first. The user logs in through OAuth with their own quinbook credentials, which is the login method the plugin's listing names.

The first request is, "Show me the slots." Slots are one of the four things covered by the plugin's read tools, the tools that retrieve information.

Next the user asks, "Which coupons do we have?" Coupons are also on the read list.

A third message says, "Find this customer's contact record and their order." Both halves match read tools, since contacts and orders complete the set of four: slots, orders, coupons and contacts.

Finally the user writes, "Now look at the orders for my other company." This request involves the plugin's multi-tenant support, its ability to work with more than one company. The listing says the plugin is multi-tenant via `me_switch_company`, so that is the name to associate with moving from one company to another. Looking up the second company's orders is again a matter for the read tools.